**Q: When my MCP client compares the `iss` in the redirect with the issuer, I normalize both URLs first to be forgiving. That's fine, isn't it?**

A: No. Model Context Protocol (MCP) authorization over HTTP requires the comparison without normalizing either value.

Timing matters too. Before opening the browser, the client must record the `issuer` from the validated authorization server metadata. Before exchanging the authorization code for a token, it must validate `iss`, the issuer parameter that servers supporting RFC 9207 add to the redirect, against that recorded value.

A missing `iss` can also be a failure. If the authorization server advertises support for it, as in this metadata field, the client must reject a response that leaves it out:

```json
"authorization_response_iss_parameter_supported": true
```